Comparing several Claude versions on summarization tests, or trying varied parameters such as different `max_tokens` or effort settings, is a matter of configuration in Anthropic's claude-cookbooks summarization evaluation. The models and their settings are listed in the Promptfoo configuration file, `promptfooconfig.yaml`. The part of that file responsible for them is the providers section.